A revenue manager reviewing an automated quoting design has two worries. The agent that sets prices might borrow a rival's figure from the internet, and the agent that writes the document might have to read hundreds of customer stories.

Per-role tool scoping in a Claude Managed Agents (beta) multiagent team addresses both. Scoping means that each specialist subagent gets only the tools its job needs, while a coordinator agent sequences the specialists and writes the result.

The Claude Cookbook sales-proposal recipe from May 3, 2026 states two benefits. First, scoping keeps the pricing specialist from pulling a competitor's number off the web, since web search is the researcher's job and the pricer works from the internal rules file and the seat count. Second, it keeps the full case-study library out of the coordinator's context, because a separate specialist reads the library and returns the two best matches.